**I added cache markers to my Claude requests in PHP. How can I tell whether anything is really being served from the cache?**

Inspect the usage data on the response. For prompt caching in the Claude API, the Anthropic PHP SDK exposes two properties on `$message->usage`, where `$message` is the result of `$client->messages->create(...)`:

```php
echo $message->usage->cacheCreationInputTokens . "\n";
echo $message->usage->cacheReadInputTokens . "\n";
```

`cacheCreationInputTokens` reflects input tokens used in creating cache entries, and `cacheReadInputTokens` reflects input tokens read from the cache, which is what a hit is. Print both across repeated requests to verify that your `cacheControl` markers are producing reads.